Drug targets is one of the connector categories in the Bio-Research plugin from Anthropic's anthropics/knowledge-work-plugins GitHub repository. Plugin files write it as `~~drug targets`, a placeholder for the tool the user connects in that category. The included MCP server is Open Targets, and UniProt and STRING are listed as other options.